# Troubleshooting: `user.message` Returns 400 After a Managed Agents Session Goes Idle

**Applies to:** Claude Managed Agents (beta) sessions created with a budget, a cap on list cost.

**Symptom.** The session went idle with `stop_reason: budget_reached`. Posting a `user.message` to `POST /v1/sessions/{id}/events` fails with a 400 error that names four event types.

**Cause.** A session at its cap refuses anything that would start new work. The four types in the error are the settle events, the only ones it still takes:

- `user.tool_confirmation`
- `user.tool_result`
- `user.custom_tool_result`
- `user.interrupt`

**An attempt that does nothing.** Because `user.interrupt` is on that list, it can look like a way to reset the session. With all threads paused at the cap, the platform accepts the interrupt and ignores it. The event is not stored, a later `GET /v1/sessions/{id}/events` does not show it, and the session stays exactly as it was. The same limit holds for every other event type: nothing sent through the events endpoint restarts work paused at the cap.

**Fix.** Update the session's budget in one of two ways:

1. Set a new value that exceeds the list cost already consumed. The comparison is against consumed cost, and the new value may be higher or lower than the previous cap. The `list_cost` field of the `session.usage` event shows how much has been consumed.
2. Remove the cap by setting `"budget": null`.

Once the update is accepted, the paused work picks up automatically. The client does not need to send a "continue" message afterward.